**The use-case index in the Zoom plugin's `zoom-general` skill**

The GitHub repository anthropics/knowledge-work-plugins includes a partner-built Zoom plugin, a Claude plugin for planning, building, and debugging Zoom integrations. One of its skills, `zoom-general`, is a cross-product reference. Under the heading "Complete Use-Case Index" it links to the guides kept in its `use-cases/` folder. Each entry pairs a link, such as `use-cases/meeting-bots.md`, with one line that says which Zoom integration task the guide handles.

One entry deals with architecture. "APIs vs MCP Routing" (`use-cases/apis-vs-mcp-routing.md`) applies official Zoom criteria to the choice among three routes: API-only, MCP-only, or a hybrid of the two. The skill characterizes the Zoom APIs as deterministic and MCP as AI-driven.

Three entries concern Zoom Apps, which run inside Zoom itself. "In-Meeting Apps" covers building apps that run directly in meeting and webinar contexts. "Immersive Experiences" uses the Zoom Apps Layers APIs to produce custom in-meeting visuals. "Collaborative Apps" addresses app state and interactions that are shared within a meeting.

Five further entries cover AI features and assisted flows. "AI Companion Integration" connects the capabilities of Zoom AI Companion to an app's workflow, while "AI Integration" adds summarization, transcription, or assistant logic using Zoom data surfaces. "Team Chat LLM Bot" describes a bot for Team Chat whose responses come from an LLM. "Customer Support Cobrowsing" implements support flows in which a customer and an agent browse collaboratively, and "Form Completion Assistant" builds guided flows that help people fill in and complete forms.